**Q: My study group swears the exam-forecast skill in Anthropic's claude-for-legal law-student plugin basically tells you what's going to be on the final. That's what it's for, right?**

No. The skill describes itself as "A forecast, not a prediction" and says it cannot tell you what is on the exam. What it can tell you is what has been on past exams and what is likely to recur given syllabus coverage. Its premise is that "Every professor's exam has fingerprints": the same hypo (hypothetical fact pattern) structures recur, the same traps come back, and the same subject ratios repeat. The skill analyzes the prior exams you have and surfaces those patterns.